**Q: Is it safe to sign out of Claude in the Office add-in and sign back in? Will I lose my chats?**

In Excel, PowerPoint, and Word you keep them. Claude for M365 keys chat history to your identity, and signing out does not change that identity, so the same conversations are listed when you sign back in.

Outlook is the exception. Signing out deletes the Outlook conversations held in the same storage, and signing back in does not bring them back. Claude for Outlook data is deleted at an account switch as well as at a sign-out, so consider that before doing either if you rely on those conversations.